**Q: I've run re-sourcing events for years, and the awkward part is always the supplier who caused the problem. My understanding is that Claude for Manufacturing leaves it to me whether they get invited again. Correct?**

Correct. In the `supplier-quote-request` skill, the candidate list includes the incumbent, the supplier on the current purchase orders, for comparison. When the sourcing event was triggered by a supplier-caused flag, the implicated supplier is the incumbent. Whether to invite that supplier back is the buyer's call, and the candidate list says so rather than deciding either way.

One related case gets extra prominence. If the implicated supplier is also the only approved source for the commodity, the skill treats that as the most serious form of single sourcing and tells Claude to say so before the package.